**Melon plugin for Claude: which tools cover charts, new music, playback and recommendations?**

Six tools in the Melon plugin's Claude marketplace listing have names pointing to those jobs:

- `chart_get`
- `newest_get_content`
- `player_play_content`
- `playlist_get_recommended`
- `recomm_dj_mallang_songs`
- `recomm_similar_songs`

The last two share the `recomm_` prefix and are the plugin's recommendation tools. The other four each carry a prefix of their own: `chart_`, `newest_`, `player_` and `playlist_`. These names line up with what the listing says the plugin offers, namely exploring Melon charts, getting personalized music recommendations, and playing songs directly in the Melon app. The listing notes that the service is currently available in Korean only.